Requests to a recruiting platform's editing agent come in two sizes. A hiring manager pastes one job posting, or an administrator asks for a pass over every open role. The developer needs wording that lets the agent tell when to split the work among helpers.

Dynamic workflows in Claude Managed Agents (beta) rely on a `system` prompt line that says when to start a run. A good line names the big tasks that call for one, such as scanning a whole repository or checking many sources, and also the small tasks the agent handles itself. A contract-review agent on `claude-opus-5-6` uses this:

```text
You review contracts. When you're asked to review more than a few contracts, start a workflow run that reads them in parallel and combines the findings. Review one or two contracts yourself, without a run.
```

The recruiting version swaps contracts for job postings and keeps both halves: many postings get a run, while one or two do not.